**Strange result: my Claude Managed Agents job produced exactly the output I wanted, then emitted `session.status_terminated`. Did something break at the end? Can I send a follow-up?**

Nothing necessarily broke. `session.status_terminated` is emitted when a session ends on completion as well as when it ends on error, so the event alone does not indicate a failure. To check for trouble, look through the session's events for `session.error`, which reports errors during processing; the paginated list is at `GET /v1/sessions/{id}/events`.

A follow-up won't work on that session, though. Terminated means the session ended and is irreversibly unusable, whichever way it got there. Compare `session.status_idle`, where the agent has stopped but is awaiting input and a `user.message` may continue the work.